Playground access comes with every organization-level role in a Claude Console organization, so the choice of role turns on what else a person must do. Someone who handles billing details needs `billing`. A teammate who manages API keys needs `developer`, and one who works in Claude Code needs `claude_code_user`. Playground-only members get `user`. Managing users is reserved for `admin`, which also holds all the permissions above. Roles in Claude Enterprise organizations are defined separately and differ from these.